`truegradient-forecast-change` is a skill in the TrueGradient Planning Analysis plugin for Claude. It compares two TrueGradient forecast families and reports exactly what changed between them. The two families it compares sit within one experiment. One example in the plugin's listing is the frozen baseline set against the current operational forecast.